CKAN MCP Server, a plugin in the Claude marketplace for CKAN-based open data portals, names three organization tools: `ckan_organization_list`, `ckan_organization_show` and `ckan_organization_search`. Its group tools follow the same list, show and search pattern: `ckan_group_list`, `ckan_group_show` and `ckan_group_search`. Tags have a single tool, `ckan_tag_list`.